# Automatic or Manual Prompt Caching: Choosing in the Claude Python SDK

Prompt caching lowers the cost of Claude API requests by caching large context, for example a long document placed in the system prompt. The `cache_control` setting turns it on, and the decision is where to put that setting.

**Start with automatic caching.** It is the recommended approach. Pass `cache_control={"type": "ephemeral"}` as a top-level argument to `client.messages.create()`, and the last cacheable block in the request is cached. No individual content block needs an annotation, so `system` can remain an ordinary string:

```python
response = client.messages.create(
    model="claude-opus-5-6",
    max_tokens=16000,
    cache_control={"type": "ephemeral"},
    system="You are an expert on this large document...",
    messages=[{"role": "user", "content": "Summarize the key points"}]
)
```

**Move to manual control when you need precision.** If you want to pick the marked block yourself, attach `cache_control` to specific content blocks in place of the top-level argument. For a system prompt, this means changing `system` from a string into a list of text blocks, since the marker is a key on the block:

```python
system=[{
    "type": "text",
    "text": "You are an expert on this large document...",
    "cache_control": {"type": "ephemeral"}
}]
```

| Need | Approach | Where `cache_control` goes | Form of `system` |
|---|---|---|---|
| Caching with the least setup | Automatic (recommended) | Top level of the request | A plain string works |
| Fine-grained control over the system prompt block | Manual | On the chosen block | A list of text blocks |